**Q: Users complain that our Claude API tutoring app drifts late in long sessions, but the eval shows no problem at all. Each case is one question and one reply. Who's right?**

Both can be. The eval's interaction shape, meaning whether a case is a single exchange, a long conversation or an agentic run, limits what it can detect. An effect that appears only in long multi-turn or agentic settings is invisible to a single-turn eval like yours. The reverse also holds: a long multi-turn or agentic eval won't capture effects that appear only in single-turn use. Because your production sessions are long and your cases are single-turn, state that mismatch up front whenever you share results, so that readers know how far they transfer.